**Side by side: one `run_tests` call, handled the ordinary way and the async way**

On the Claude Messages API, the same custom tool can be answered in two ways. Both start from this definition, which has no field for async behavior:

```json
{
  "name": "run_tests",
  "description": "Run the test suite of one package. A run takes minutes.",
  "input_schema": { "type": "object", "properties": { "package": { "type": "string" } }, "required": ["package"] }
}
```

Both also receive the same call: a `tool_use` block with ID `toolu_01`, name `run_tests` and input `{ "package": "api" }`.

**Ordinary handling.** The application holds its reply until the tests finish. Claude sees none of that turn's tool results before the slowest call returns.

**Async handling.** The application replies at once in a `user` message:

```json
{ "type": "tool_result", "tool_use_id": "toolu_01", "content": "Started job 12. The tests are still running.", "status": "running" }
```

Because this first result has `status: "running"`, the call is an async call. It keeps running until `messages` contains a final result for it, meaning a `tool_result` without that status. The `tools` array must also declare the wait tool, which the model calls when it has nothing else to do or say until a result arrives.

The async route takes three requests when the model waits. The third uses, for example, `"model": "claude-opus-5-6"` and `"max_tokens": 16000`, declares the same `tools` as the request before it, and carries five alternating `user` and `assistant` messages: the task, the test call, the running result, the `wait` call, and the message with the outcome. Nothing earlier is dropped.

Async tools suit work that takes minutes. For a tool that returns in seconds, the ordinary route is simpler, since a later result usually costs another request and response. They require Claude Opus 4.8 or newer and no beta header of their own.